At month's end, the bookkeeper for a landscaping firm asks how many texts and calls the firm's AI agent has been making, and the office manager asks where the client phone numbers are kept.

Both questions fall under the contacts and usage capability of AgentPhone, a connector in the Claude marketplace that gives AI agents a phone line. It manages an address book and tracks message, call and number usage. Its listed tools include:

```
manage_contact
list_contacts
get_usage
account_overview
```

The office manager's address book is handled by `manage_contact` and `list_contacts`, while the bookkeeper would turn to `get_usage` and `account_overview` for the activity she asked about.